During budget planning, a site reliability manager is asked whether the team can drop its monitoring and timing tools now that engineers have an AI assistant. He needs a reasoned answer.

Anthropic's own advice is to keep both. Its October 6, 2025 article "Optimize code performance quickly" recommends using the two approaches together for best results, because they answer different questions. Traditional profiling tools like Chrome DevTools or Datadog show where an application spends time and help identify hot spots in production environments. AI tools like Claude explain why specific code is slow and suggest concrete optimizations.

In practice, an engineer who sees a slow function in Datadog can paste it into Claude.ai for analysis. The manager's answer is that the profiler locates the production hot spot, while Claude supplies an explanation and a proposed fix.